The Mollie MCP server exposes the Mollie API to AI agents as tools, and its Claude marketplace listing names subscriptions among the things those agents can handle. The tools for customers, mandates and subscriptions include `CreateCustomer`, `CreateMandate`, `GetMandate`, `CreateSubscription` and `CancelSubscription`. One of these five is named for customers, two for mandates and two for subscriptions.